**Anthropic's recommended memory export prompt**

The recommended memory export prompt is text that a user sends to another AI service before importing memory into Claude. It was written specifically to collect all of the user's context in one chat. The prompt tells the service to list every memory it has stored plus any context learned from past conversations, and to put everything in a single code block so it is easy to copy. Each entry follows this format:

```
[date saved, if available] - memory content
```

Claude's memory import, which receives this output, is experimental.